**Is there an example anywhere in Anthropic's plugin repos showing how two parts of a Zoom App can share data?**

Yes. Anthropic's knowledge-work-plugins GitHub repository has a partner-built folder containing the Zoom plugin, a Claude plugin for planning, building and debugging Zoom integrations. Inside it, the zoom-apps-sdk skill carries an example titled "App Instance Communication", at `partner-built/zoom-plugin/skills/zoom-apps-sdk/examples/app-communication.md`. It shows how to keep data in sync between the copy of a Zoom App running in the main Zoom client and the copy running inside a meeting, using two Zoom Apps SDK methods: `connect()` and `postMessage()`.